**Does Smarsh archive Claude conversations?**

Smarsh Capture does, for Claude Enterprise. It connects directly to the Claude Compliance API to help organizations monitor and retain Claude Enterprise interactions. You get structured access to Claude conversations, consistent complete records, and support for audit and regulatory response, which supports company-wide Claude Enterprise adoption and governance.

The product you use matters here. Conversation content such as prompts and model responses is not available through the Compliance API for Claude Platform, which provides activity feed events only. On Claude Enterprise, the Primary Owner enables the API, and the Smarsh setup guide covers the connection.